**Unverified or missing Projects in Claude Code usage reports**

A usage report might list someone's Claude Code usage without any Project if the claude.ai Project that Claude Code sent is one they cannot open. Where a Project does appear, it may be the developer's own pick, and Anthropic makes no check that the work is part of that Project. The term for this is self-reported attribution, and it describes usage by Project, the reporting feature for Claude Enterprise organizations that are eligible for Project tags.